**A slower fetch that buys a faster answer**

Losing 9.5 seconds early in a job was worth it for the 20.4 seconds gained at the end in a November 2026 Claude Cookbook test on Claude Opus 5.5 at medium effort. Page retrieval rose from 17.3s to 26.8s, since writing a script was part of those requests. The final answer dropped from 29.6s to 9.2s: code had already summed the insurance payouts and printed the total, leaving the model just to state it. This trade comes from programmatic tool calling, the Claude API feature in which a model-written script calls your tools from a code execution container.